**Resumable Messages by cloud, with restrictions**

Resumable Messages, the feature that allows a Claude request to pause, has beta status on every platform that offers it. The two Bedrock options carry restrictions.

| Platform | Status | Restriction |
| --- | --- | --- |
| Claude API | Beta | |
| Claude Platform on AWS | Beta | |
| Claude Models on Google Cloud (Anthropic managed) | Beta | |
| Claude Models on Google Cloud (Google managed) | Beta | |
| Microsoft Foundry | Beta | |
| Amazon Bedrock | Beta | Not in AWS GovCloud |
| Amazon Bedrock (bedrock-runtime) | Beta | InvokeModel only, not Converse; not in AWS GovCloud |